A project that was private in the earlier version of Claude Security may be visible to more people after its move to the new experience. Certain members of the organization can see such a project and its vulnerability findings, and lacking GitHub access to the repository doesn't prevent it. In this beta for Enterprise plans, those members are the ones who hold "View all projects."